**Q: I run several PreToolUse hooks in Claude Code. What changed for hooks in 2.1.326, and why are some transcript lines red now?**

Claude Code 2.1.326 made three hook improvements. When more than one hook answers the same tool call, a PreToolUse hook's `updatedInput` is kept better, so its rewrite of the input runs in more cases. If a PreToolUse hook exits with code 127, the error now says that its check may not have run. The colors you noticed come from the transcript change for hook failures, blocks and timeouts: failures show in red instead of grey, a hook that stops Claude shows in yellow, and the reason is printed underneath.